**"Containers can be escaped, so why bother?"**

During a team discussion, a senior engineer named Gareth argues against wrapping local Model Context Protocol (MCP) servers in anything. A determined attacker can break out, he says, so the team may as well launch the servers directly.

Gareth is right on one point: a container around a local MCP server is not an impenetrable boundary. His conclusion does not follow, though. A server launched directly runs as a child process of the user's account, inherits environment variables and can read whatever that account can read. A container removes this default access to the environment, the files and the keychain, and that default access is what the common attacks rely on.

The team therefore runs third-party servers in containers, with Docker or Podman for example, and mounts only what each server needs.